A customer-support chat on Claude Fable 5.2 shows a small badge when the backup model answered. The developer triggers it by looking for `fallback` blocks in `content`, and the badge misses some turns. The chat uses refusal fallbacks, a beta Claude Messages API feature (`fallbacks` parameter, header `anthropic-beta: server-side-fallback-2026-07-01`) that re-runs declined requests on another model. So-called sticky turns are served by the fallback model without any `fallback` block. The served-by signal lives in `usage.iterations`, as an entry with `type: "fallback_message"`. It needs a second check that `stop_reason` is not `"refusal"`, because the fallback model can itself refuse. With the response JSON in `$response`:

```bash
if [ "$(echo "$response" | jq -r '.stop_reason')" != "refusal" ] && \
   echo "$response" | jq -e '[.usage.iterations[]? | select(.type == "fallback_message")] | length > 0' > /dev/null; then
  echo "fallback model served this turn"
fi
```